A Slack bot can receive events without exposing a public URL if Slack sends them over a WebSocket, a delivery method called Socket Mode. The Python data analyst bot for Claude Managed Agents in the Claude Cookbook works this way. Both Socket Mode and the scopes the bot requires are enabled by `slack_app_manifest.yaml`, which you paste after selecting Create New App → From a manifest. Once the app is installed to the workspace, `/invite @databot` adds it to the channel you choose.